Franklin Templeton Funds and Insights, a connector listed in the Claude marketplace, is limited to public fund information, fund document links and published investment insights. It does not access client accounts, holdings or transactions, and it does not execute trades. The content that it returns is informational and is not personalized investment advice.